# Questions and Answers on Upstream Tracking and Limits in `validate-plugins`

These answers concern the `validate-plugins` action in anthropics/claude-plugins-community, which validates Claude plugin marketplace repositories in CI.

**Which checks follow changes in the CLI?**
Two of the three layers do. The canonical schema layer (step 20) tracks upstream through a fresh CLI install on each run, and the per-plugin quality layer (steps 30, 40 and 41) uses that same CLI. The security/policy layer (step 11) is static by design. Its rules, called invariants, are deliberately stricter than the canonical schema and form the organization's policy floor.

**Which CLI version gets installed?**
The `claude-cli-version` input decides. Although it defaults to `latest`, that value is only the fallback. Consumers must pin a version and have renovate or dependabot bump it.

**Can an internal mirror be used?**
Yes. `npm-registry` is an optional input for an internal npm mirror, and it is empty by default.

**Where may external plugins be cloned from?**
Only from hosts in `allowed-hosts`, the SSRF (server-side request forgery) allowlist. The default hosts are `github.com gitlab.com bitbucket.org`.

**How long may one external plugin take?**
`external-timeout-secs` caps the clone plus validation of each plugin, with a default of 120 seconds.

**Are command sources accepted?**
Only for plugins named in `command-exempt`. A listed plugin may use a `{"source":"command"}` source, and it skips invariant I5 (the SHA requirement) as well as step 30 (external validation). Invariant I9 still constrains it: `source.command` has to consist of plain space-separated words drawn from `[A-Za-z0-9._/=:-]`. Command sources from unlisted plugins continue to fail.